# Do and don't: what a transparency log verifier carries between runs

Verifying the Access Transparency transparency log (beta) depends on memory. A run ends by saving the checkpoint it verified (a signed tree size and root hash) and a record of each event it verified.

**Do** start each later run from the saved tree size. The consistency proof response delivers the latest checkpoint along with the proof. When the tree has grown, verify the RFC 9162 proof from the saved size and root hash to the new pair.

**Do** compare an event read again from the Activity Feed with its record. Index and leaf bytes must match, and an event that had an index may not lose it.

**Don't** assume that a clean run covered old events. Re-reading only recent ones re-checks only those. To test older events again, verify the copies you kept.

**Do** keep the same `--state` file, `--org` value and schedule when upgrading `axt-verify`, Anthropic's Go verifier. The append-only check then continues from the previous run.

**Don't** reset the state because an outdated release is failing. A release before `v0.2.0` rebuilds leaf version `0x01` but not `0x02`. Once the log writes `0x02`, that release fails every event with such a leaf and exits with status `1`, while `0x01` leaves still verify. `axt-verify version` prints the release, and running `v0.2.0` or later on the same state file clears those failures.

**Don't** feed an earlier release a state file that a newer release has saved. It would report every event still waiting for a checkpoint as a failure. Copy the file before the newer release's first run, and use that copy for any return.